**Integration Surface layer (Zoom plugin, Contact Center architecture)**

The Integration Surface is the first of four layers in the Zoom Contact Center architecture described by the partner-built Zoom plugin in Anthropic's knowledge-work-plugins repository. It names where an integration runs and lists three options. The first is a Zoom Contact Center App, which is a webview embedded in the Zoom client. The second is the Web SDK/Campaign SDK, used on external sites. The third is the native SDK for Android and iOS.